**Q: I just set up the law-student plugin from anthropics/claude-for-legal. What do I say to get flashcards going, and what options does it take?**

The flashcards skill is meant to be used when you say "drill flashcards", "make flashcards from" or "quiz me on cards", or when you otherwise want to memorize rules. You can also call it by name as `/law-student:flashcards`. Its argument pattern is a subject followed by a mode flag:

```
[subject] [--generate | --drill | --review | --stats | --session <n>]
```

The subject is a class name or topic. Of the five flags, `--generate` creates cards, `--drill` quizzes you, `--review` browses the deck, `--stats` shows progress, and `--session <n>` runs a focused session of n cards.